**`SECOND_REQUEST_DEADLINE_SECONDS = 4`**

In Anthropic's Python refresh sample for Linked billing (Claude Platform OAuth, beta), this constant allows a second request only within 4 seconds of the first.

```python
REQUEST_TIMEOUT = httpx2.Timeout(10, connect=2)
SECOND_REQUEST_DEADLINE_SECONDS = 4  # keep this under the 10-second read timeout
```

`REQUEST_TIMEOUT` gives 2 seconds to reach `auth.claude.com` and 10 seconds for an answer. The 4-second limit lets the retry arrive within the 30 seconds allowed for resending a replaced refresh token. Being shorter than the 10-second wait, it also stops a timed-out request from being resent. A failed secret store write is retried with no new refresh.